**Why a streamed tool input is parsed only at the end**

A client streaming a Claude API response receives a tool call's JSON in pieces, each one a partial string and not the whole object. The correct handling is to keep appending the pieces and hold off on parsing until the block is finished. Pydantic can then parse the joined string, or the SDK helpers can handle the parsing. The pieces travel in `content_block_delta` events, and the signal that the tool use content block has ended is the `content_block_stop` event. This description comes from the evaluation set in the Claude Cookbook's Retrieval Augmented Generation guide, published July 2, 2024.